**Q: I'm new to equity research. Before I can compare a company with its public peers, what data do I pull and what do I compute from it?**

The valuation reference of the initiating-coverage skill, in the equity-research plugin of Anthropic's anthropics/financial-services repository, lists four inputs for a trading comparables analysis: the current stock price and shares outstanding, the latest fiscal-year financial statements, next-year consensus estimates (NTM, for Next Twelve Months), and historical growth rates.

Three market metrics are then calculated:

```
Market Cap = Share Price × Shares Outstanding
Enterprise Value = Market Cap + Debt + Minority Interest + Preferred - Cash
Net Debt = Total Debt - Cash & Equivalents
```

Enterprise value adds debt, minority interest and preferred to market cap and subtracts cash.